# Troubleshooting: the Claude monthly recap is missing

**Symptom:** You expect to see the monthly recap, the page where Claude reflects your usage back to you, and you cannot find it, or it has disappeared.

**Check where you are looking.** On the web and in Claude Desktop the recap sits inside Settings. Open **Settings > Wellbeing**, find **Reflect**, and select "View." The older Settings layout has a different path, **Settings > Reflect**.

**Check your plan.** Free, Pro, Max, and Ultra plans have the recap. It isn't available on Team or Enterprise plans.

**Rule out platform and region.** The recap works on the web, Claude Desktop, and Claude for iOS and Android, and it is available in all regions where Claude is offered.

**Check memory.** A recap appears only while memory is turned on. If you had one before and it vanished after you switched memory off, it has been hidden.

**Allow for the rollout.** The feature is reaching users gradually. With an eligible plan and memory on, you may still not have it, and the remedy is to check back later.

**Related problem: you turned memory off in order to erase your recaps.** That does not erase them. Switching memory off hides stored recaps and leaves them stored. Removing them takes a separate action, "Delete stored reflections," which is at the bottom of the Reflect page. You do not have to turn memory back on first, because the option works with memory on or off.